**The extra address line in Claude Code's gateway trust prompt**

A trust prompt that names the developer machine's address, the Claude apps gateway's address, and a declared block holding both means three sign-in checks succeeded. The gateway's hostname resolved only to addresses within a single declared block, with no outside record, not even a private or IPv6 one. The machine connected from within that block, and it connected directly. Claude Code v2.1.268 or later applies these checks at `/login` to gateways inside a block listed in the managed setting `gatewayInternalNetworks`.